An engineer modernizing a very large legacy codebase has been chopping the work into many short agent runs because there is so much code to read. She wants a single Python Agent SDK session with far more room.

A session gets a 1M-token context window through the `model` field of `ClaudeAgentOptions`, in one of two ways. She can choose a model that has that window by default, such as `claude-opus-5-5`, or the `[1m]` variant of a model that has one, such as `claude-opus-4-6[1m]`.

```python
from claude_agent_sdk import ClaudeAgentOptions

default_window = ClaudeAgentOptions(model="claude-opus-5-5")
variant = ClaudeAgentOptions(model="claude-opus-4-6[1m]")
```

With a model that has the window by default, such as `claude-opus-5-5`, sessions compact near 400K tokens by default, so she should expect compaction well before the full million.